**Our monorepo uses pnpm and one package uses Bun. Does the Managed Agents cloud sandbox only have npm? And which Node.js does it run?**

All four common JavaScript package managers are pre-installed in Claude Managed Agents (beta) cloud sandboxes: npm, Yarn, pnpm and Bun. Your agent can use pnpm and Bun immediately.

Two Node.js versions are installed, 22 and 24. The `node` command runs the default, Node.js 22. When a package needs the newer release, switch with:

```bash
source use-node-24
```

That command changes the current shell to Node.js 24, so run your build in the same shell after sourcing it. These versions describe `cloud` environments, the containers on Anthropic-managed infrastructure. In a self-hosted sandbox, Node.js is whatever your worker provides.